**A colleague already self-hosts Claude Managed Agents: what do you do?**

Suppose you are a member of a Claude Console organization that has already been granted self-hosted Claude Managed Agents. You use that access by signing in to the Claude Console and switching over to the organization that holds it. If none of your organizations has access yet, both the product and the download of its release archive are requested through the Anthropic account team.